**Collecting reasoning and answer into separate variables**

*Claude Python SDK. As far as I know the stream object only hands me strings. How do I keep the thinking summary apart from the reply?*

The object returned by `client.messages.stream(...)` can be read two ways. `for text in stream.text_stream:` yields the response text, which suits simple printing. Iterating the stream itself, `for event in stream:`, yields events, and events tell you what kind of delta each piece is:

```python
reasoning, answer = [], []
for event in stream:
    if event.type == "content_block_delta":
        delta = event.delta
        if delta.type == "thinking_delta":
            reasoning.append(delta.thinking)
        elif delta.type == "text_delta":
            answer.append(delta.text)
```

The attribute differs by type: `delta.thinking` for thinking, `delta.text` for text. To receive summary text, send `thinking={"type": "adaptive", "display": "summarized"}`, because many models omit it by default.